A credit analyst at a lender is looking at a sponsor's buyout model with a senior loan and a junior loan. In year four the junior loan is repaid while the senior still has a balance, and she wants a list of what a borrowing schedule should get right.

Anthropic's lbo-model skill (model-builder plugin, financial-services GitHub repository) supplies one. When an LBO (Leveraged Buyout) model has debt or financing schedules, the checklist Claude runs after completion verifies five things. Beginning balances tie to the deal's sources or to the prior period. Interest is calculated on the appropriate balance, typically the beginning one. Paydowns respect both the cash available and the priority order among tranches, the separate layers of debt. Ending balances cannot be negative. Totals sum the tranches correctly.

Her year-four question falls under the priority check, since multiple tranches usually have a repayment order.